`items.amount` in the Anthropic Terraform provider's `anthropic_effective_spend_limits` data source holds a row's effective limit. It is a String containing a non-negative integer in the minor unit of the row's `currency`, which means cents for USD. A `null` value indicates that no limit applies for that row's `period`. Each period resolves independently, however, so a different period may still cap the same member.

```hcl
data "anthropic_effective_spend_limits" "all" {}

output "amounts" {
  value = [for row in data.anthropic_effective_spend_limits.all.items : row.amount]
}
```